A tool that can only read cannot be turned into a cause of data loss, whatever arguments Claude is tricked into giving it, and most workflows need nothing beyond reading. For a local MCP file server, that makes `list_files` and `read_file` safe to call freely. Writing belongs in its own `write_file` tool with its own scrutiny, and developers should consider leaving `delete_file` out entirely. Anthropic's `build-mcpb` skill, in its `local-security.md` reference, names this approach read-only by default.